A hobbyist who built a birdwatching-log assistant is drafting a tutorial about it. One chapter shows Claude rereading old conversations and rewriting the assistant's cluttered notes, and the draft claims the technique suits every kind of workload.

That claim needs a limit. The technique is a dream, a research preview feature of Claude Managed Agents on the Claude API. A dream reads a memory store plus past session transcripts and produces a new, reorganized memory store. Dreams are not eligible for zero data retention (ZDR), so a workload that needs ZDR cannot use them. One exception exists: self-hosted Managed Agents under Legacy ZDR.

The corrected chapter should state both the rule and that exception. It can add that sessions are stateful resources whose transcripts persist until the developer deletes them.